**I asked the `/claude-api` skill for a Managed Agents team of subagents and expected `coordinator`. It wrote `multiagent_20261001` instead. Is that a mistake?**

No, that output is intended. Claude Code 2.1.309 (October 22, 2026) changed the `/claude-api` skill to build Managed Agents subagent teams on `multiagent_20261001` instead of `coordinator`. The same change put dynamic workflows on by default for the teams the skill builds. Your expectation of `coordinator` matches what the skill used before that release. To see which behavior your install should have, check the version with `claude --version`; 2.1.309 is where the switch happened.